# Reply on a team help thread: "Our issuer lives on port 8443"

**Question.** We run an OIDC provider whose tokens carry `iss` set to `https://idp.corp.internal:8443`. Is Workload Identity Federation (WIF), Anthropic's exchange of provider JWTs for access tokens, out of reach for us?

**Reply.** It is usable, provided that Anthropic never has to connect to that address. The URL constraints cover only the URLs that Anthropic fetches. For those, `issuer_url`, `jwks.discovery_base` and `jwks.url` need the `https` scheme, port `443` (written out or left as the default), and a public DNS hostname that resolves to public IP addresses. An IP literal is not accepted. Breaking a constraint produces `400 invalid_request_error` with the offending field at the front of the message, such as `issuer_url: url must use https scheme`.

Three JSON Web Key Set (JWKS) configurations keep Anthropic from fetching `issuer_url`:

1. `inline` mode.
2. `explicit_url` mode.
3. `discovery` mode with `jwks.discovery_base` set.

With any of them, `issuer_url` is just a string that gets compared with the token's `iss` claim, so an internal hostname and port 8443 are both allowed. A `jwks.url` or `jwks.discovery_base` that Anthropic connects to still has to meet the public URL constraints.

A successful registration does not prove that your tokens will be accepted. Anthropic validates at two moments: when you create or update an issuer or rule, and when it verifies a JWT during the token exchange. Check your provider's signing algorithm before that second moment arrives. Anthropic takes ES256, ES384, ES512, RS256, RS384, RS512, PS256, PS384 and PS512, and it turns away `HS256`, `HS384`, `HS512` and `none`.